A remote client built on the TypeScript Agent SDK can explain a worker's graceful exit without waiting for the heartbeat to time out. The host CLI supplies a brief snake_case explanation in `reason`, with `"remote_control_disabled"` and `"host_exit"` as examples. One caution applies: resuming a session replays earlier shutdown notices, so the client should disregard them in that case and respond only during a live stream. The notice is a system message with subtype `"worker_shutting_down"`, typed as `SDKWorkerShuttingDownMessage`.